**What "clear" means in a Claude prompt**

"Clear" is one half of the "being clear and direct" prompting technique in Claude Academy's course "Claude with Amazon Bedrock". A clear prompt to Claude does three things:

- It uses simple language that anyone can understand.
- It states exactly what the writer wants, without beating around the bush.
- It leads with a straightforward statement of Claude's task.

"Write three paragraphs about how solar panels work" is a prompt that meets this standard.